**Migrating to the Claude SDK's tool runner. Do my tool functions still have to catch exceptions and build `is_error` results themselves?**

They don't. The tool runner (`client.beta.messages.tool_runner()` in the Python SDK) handles error wrapping internally, along with result formatting and conversation management. A tool function can raise when something is wrong:

```python
import json

from anthropic import beta_tool


@beta_tool
def create_calendar_event(
    title: str, start: str, end: str, attendees: list[str] | None = None
) -> str:
    """Create a calendar event with attendees."""
    if attendees and len(attendees) > 10:
        raise ValueError("Too many attendees (max 10)")
    return json.dumps({"event_id": "evt_123", "status": "created", "title": title})
```

The `try`/`except` that produces a `tool_result` block with `is_error: true` belongs to hand-written Claude API loops. With the runner, you can drop that code, along with the lines that build result blocks and append messages.